# Decision guide: single agent, subagents or a dynamic workflow?

Claude Code can handle a task with a single agent, with subagents, or with a dynamic workflow. In a dynamic workflow, Claude stops orchestrating turn by turn: it writes a JavaScript script for the job, and the Workflow tool's runtime runs that script in the background. The feature exists for work that requires more agents than one conversation can coordinate.

## Three questions

1. **Does the task outgrow one context window?** If so, a dynamic workflow is worth considering.
2. **Must verification be enforced by structure?** A workflow puts the check in the script, so the check runs.
3. **Is the orchestration itself worth keeping?** The script is a file. You can read it, edit it, save it and run it again.

Any one of these conditions can justify a workflow. When none applies, a single agent or subagents avoids the main drawback.

## The drawback

You pay in tokens. A workflow's many subagents consume substantially more than a single-agent session does.

## The shape of a good fit

Look for three features together: many pieces, real judgment on each piece, and a verification step. That shape appears in:

- fact-checking a report against source documents, using parallel verifier and skeptic subagents
- document audits
- content migrations
- research synthesis
- triage queues

A draft investor update is a typical case. It holds many independent claims, each claim needs judgment, and the verification must actually take place. Together these demands exceed what one context window comfortably holds.